**A customer sent a screenshot in which Claude mentions a short tag we never generated, next to an async job. How did that get there?**

It is probably the call's short reference. With async tools, the text that the Claude API adds to results gives each async call one. It's meant for Claude's own use, but it can still appear in Claude's responses or thinking.

Anyone who can read those can see the reference, and that includes your application's users. Don't treat it as hidden, and don't take its presence as a sign of authenticity, because it doesn't prove that a result is real. It isn't the call's `id` either, and your code neither sends nor parses it.